Two tests identify a failed tool call in TypeScript code running Claude's tool runner (beta): the block's `type` equals `"tool_result"` and its `is_error` is truthy. Before applying them, rule out a missing message and string content, so the loop only iterates over blocks.

```typescript
for await (const message of runner) {
  const toolResultMessage =
    message.stop_reason === "tool_use" ? await runner.generateToolResponse() : null;

  if (toolResultMessage && typeof toolResultMessage.content !== "string") {
    for (const block of toolResultMessage.content) {
      if (block.type === "tool_result" && block.is_error) {
        console.error(`Tool error: ${JSON.stringify(block.content)}`);
      }
    }
  }
}
```

The message being checked is supplied by `generateToolResponse()`.